Which platform carries the traffic determines where a company begins. Amazon Bedrock has a procedure of its own, and other platforms start from the availability information for the feature. On Claude Platform, a company approved by Anthropic has an Organization Admin run a one-time sequence in the customer-traffic organization, keeping to the order since certain settings are irreversible. Not every approved company may include a promptable offering. The result is an organization prepared to offer Enterprise Frontier Safeguards (EFS) to its customers.